Tariq maintains a support bot for AWS hosting questions, built on Claude through Amazon Bedrock. His workaround for keeping it in line is to paste a block of rules in front of every customer question: "mention AWS services", "don't mention competitors", and a dozen more. The block grows each week.

Putting requirements in the user message is the weaker approach, for four reasons. Tariq has to anticipate every possible question and edge case. The list becomes unwieldy and repetitive. Users see the internal instructions, which clutters the conversation. The right requirements also change with each question asked.

A system prompt, which is guidance sent apart from the user's messages, fits better. Tariq describes a role once, such as an AWS cloud support specialist, and passes it in Python as `system=[{"text": system_prompt}]` on the `converse` call. The user message then carries only the customer's question.